**My desktop environment already lets me open `/dev/kvm`, so I can skip joining the kvm group for Cowork, can't I?**

No, join the group anyway. Some desktop environments do grant the logged-in user access to `/dev/kvm` without group membership, but that device isn't the only one involved. Cowork, the part of the Claude desktop app for longer agentic work, also needs `/dev/vhost-vsock` on Linux (where the app is in beta), and only members of the `kvm` group can open that device. Add your user to the group:

```bash
sudo usermod -aG kvm $USER
```

After running the command, log out and log back in.